The treasurer of a growing company expects to negotiate a loan later this year. He asks counsel whether each subsidiary could quickly show proof from its state that it is in order, and nobody remembers when that was last checked.

That proof is a good standing certificate, and the entity-compliance skill in Anthropic's claude-for-legal corporate-legal plugin checks for gaps in its health audit:

```
/corporate-legal:entity-compliance --audit
```

The audit reads each entity's `confirmed_good_standing` date. When there is no date, it is unknown whether the entity is in good standing, and the audit flags this as a risk if a transaction requires a certificate on short notice. When the date is older than 12 months, the audit treats the confirmation as stale and worth refreshing, especially if M&A or financing is anticipated. The report counts entities under "No record" and "Stale (>12 months)".